Owner and Primary Owner are the two roles that count as "Owner" when an MCP tunnel credential leaks in Claude Enterprise. A person in either role reaches the tunnel's page through **Organization settings > Tunnels** in claude.ai (https://claude.ai/admin-settings/tunnels). Any step of the leak response that doesn't name the Owner falls to the engineer who runs the tunnel stack.